Elena is building a weekly check-in assistant for a volunteer food bank. Each week starts a fresh conversation, and she wants Claude to pick up last week's notes. She also wonders where those notes would be stored.

The memory tool, which is generally available, covers this. It is client-side: Claude asks to `view` and `create` files under `/memories`, and the developer's code decides where those files land.

The Building blocks code-along in Anthropic's `anthropics/cwc-workshops` repository demonstrates it:

```bash
python 06_memory.py
```

Session 1 is a Saturday debrief. Session 2 comes a week later in a brand-new conversation and reads what session 1 wrote. Elena watches the `memory.` lines in session 2, then looks in `./sutro_memories/`. The API kept none of it. The demo wipes and recreates that folder on purpose every time it runs.